# Worked example: an agent mails a copyright notice about a Claude user

A literary agent is authorized to act for a poet. The agent believes that someone using Claude is infringing the copyright in one of the poet's collections and prepares a written claim to mail to Anthropic. Bracketed text marks details that the agent fills in.

```
Anthropic PBC
548 Market Street
PMB 90375
San Francisco, CA 94104-5401
Attn: Legal / Copyright Agent

Work: [description of the poetry collection]
Location: [where the material is on the platform]
Contact: [address, telephone number, e-mail address]

I have a good-faith belief that the disputed use is not
authorized by the copyright owner, its agent, or the law.

I state, under penalty of perjury, that the above information
is accurate and that I am authorized to act on the copyright
owner's behalf.

[Signature]
```

The "Work" and "Location" lines answer two distinct requirements: a claim has to describe the copyrighted work said to be infringed, and it has to describe where the allegedly infringing material sits on the platform. The "Contact" line gives the claimant's own details; address, telephone number and e-mail address are examples of what serves.

The first declaration covers all three possible sources of authorization: owner, agent and law. The second is the one made under penalty of perjury. Since the agent does not own the copyright, the agent asserts authority to act for the owner. Had the poet filed personally, that sentence would say that the poet is the copyright owner.

The letter goes to the address at the top, for which Anthropic lists the phone number (415) 326-6303.